Claude Security is Anthropic's product for finding and fixing vulnerabilities in code. Anthropic says it reasons about a team's code like a security researcher, and lists three activities: scanning for vulnerabilities, validating the findings, and proposing targeted patches. On Anthropic's cybersecurity solutions page it is listed among the tools available to all security teams.